**Q: I'm new to administering our Claude Team account and keep seeing us called the "Controller." What does that actually let us decide?**

Two decisions come with the role. First, your organization controls who can be a member of its team. Second, it provides Anthropic with instructions for how the data submitted by its Users can be used. "Controller" is the term that Anthropic's Commercial Terms of Service apply to a commercial customer that creates a Claude for Work account, on either the Team or the Enterprise plan. Anthropic is the "Processor" in this arrangement and only processes the data as you instruct, in order to provide the Claude service. Your organization may also access and export data that its Users submit, such as conversation history.